# Code review: retrying a Claude Code `-p` job after a 401

The script under review runs Claude Code in non-interactive mode (`-p`) and authenticates with a long-lived token in `CLAUDE_CODE_OAUTH_TOKEN`.

```bash
export CLAUDE_CODE_OAUTH_TOKEN="$NIGHTLY_TOKEN"
# On failure, retry: this machine also has a stored login
claude -p "Summarize today's commits" || claude -p "Summarize today's commits"
```

**Comment 1: the stored login is not a fallback.** With `CLAUDE_CODE_OAUTH_TOKEN` set, Claude Code keeps sending that value after a request fails with a 401 and doesn't switch to a stored login's token. The retry sends the same dead token. Generate a fresh one with `claude setup-token` and restart with it, or unset the variable and run `/login`. In a session, `/status` lists this credential as an `Auth token` row reading `CLAUDE_CODE_OAUTH_TOKEN`.

**Comment 2: the assumption may come from an older release.** Before v2.1.225, Claude Code could replace the variable's value mid-session with a stored login's short-lived access token. The session then failed with 401 errors again once that token expired.

**Comment 3: these are the failures to expect.** In `-p` mode and in the Agent SDK, a revoked or expired token has the structured error code `authentication_failed` and reads as one of these lines:

```text
Failed to authenticate: OAuth token revoked. Please log in again or contact your administrator.
Failed to authenticate: OAuth token revoked. Set CLAUDE_CODE_OAUTH_TOKEN to a new token from `claude setup-token`, or unset it and run `claude auth login`.
Failed to authenticate. API Error: 401 OAuth access token has expired ...
```

**Comment 4: keep a non-interactive credential.** A job that relies on a saved login recovers when someone runs `claude` in the same environment, completes `/login` and reruns the command. This nightly job can't sign in interactively, so it should use `ANTHROPIC_API_KEY` or a long-lived `claude setup-token` token.